So far, a grant-application helper has relied on a hand-kept allowlist in its code to avoid calling models that would store eligible clients' requests or responses. The developer would like Amazon Bedrock itself to refuse those models on `bedrock-runtime`.

The retention mode `none` does this, and setting it is part of offering zero data retention (ZDR) to end customers on Amazon Bedrock. After checking your models and noting the current mode, run:

```bash
aws bedrock put-account-data-retention --mode none --region us-east-1
```

Repeat the step in each AWS region that you use, and only in accounts that have ZDR. Don't change the mode if the account or project serves Claude Fable, since `none` can block Claude Fable; contact your Anthropic account team instead. If the account or a project was set up for Enterprise Frontier Safeguards, ask the account team before changing its mode. The `bedrock-mantle` endpoint has its own setting.